Claude Sonnet 5's system card and its system prompt are hosted on different sites. The system card, which covers safety evaluations and deployment decisions, is on www.anthropic.com at https://www.anthropic.com/claude-sonnet-5-system-card. The system prompt that Claude Sonnet 5 uses on claude.ai and the Claude apps is in the platform.claude.com docs under `release-notes/system-prompts`, at https://platform.claude.com/docs/en/release-notes/system-prompts/claude-sonnet-5.